**The callback interface of the Zoom Video SDK for Windows**

Events in the Zoom Video SDK for Windows reach an application through a C++ interface named `IZoomVideoSDKDelegate`. The Windows API reference in the partner-built Zoom plugin, part of Anthropic's knowledge-work-plugins repository, declares every method of this class as pure virtual, in the form `virtual void ... = 0`. A pure virtual method has to be supplied by a subclass, and the application registers its implementation with `IZoomVideoSDK::addListener(IZoomVideoSDKDelegate* listener)`.

Session events form the first group. `onSessionJoin()` takes no arguments. `onSessionLeave` exists twice, once without arguments and once with `ZoomVideoSDKSessionLeaveReason eReason`. Errors arrive through `onError(ZoomVideoSDKErrors errorCode, int detailErrorCode)`. Two password callbacks, `onSessionNeedPassword` and `onSessionPasswordWrong`, each receive an `IZoomVideoSDKPasswordHandler* handler`.

User events come next. `onUserJoin` and `onUserLeave` deliver an `IZoomVideoSDKUserHelper*` together with a list, `IVideoSDKVector<IZoomVideoSDKUser*>* userList`. `onUserHostChanged` delivers the same helper with a single `IZoomVideoSDKUser*`. `onUserManagerChanged` and `onUserNameChanged` omit the helper and pass just the user.

Messaging is split between chat and the command channel, which the reference describes as custom signaling. The three chat callbacks all begin with an `IZoomVideoSDKChatHelper*`, while the two command channel callbacks take no helper:

```cpp
virtual void onChatNewMessageNotify(IZoomVideoSDKChatHelper* pChatHelper,
                                   IZoomVideoSDKChatMessage* messageItem) = 0;
virtual void onChatMsgDeleteNotification(IZoomVideoSDKChatHelper* pChatHelper,
                                        const zchar_t* msgID,
                                        ZoomVideoSDKChatMessageDeleteType deleteBy) = 0;
virtual void onChatPrivilegeChanged(IZoomVideoSDKChatHelper* pChatHelper,
                                   ZoomVideoSDKChatPrivilegeType privilege) = 0;

virtual void onCommandReceived(IZoomVideoSDKUser* sender, const zchar_t* strCmd) = 0;
virtual void onCommandChannelConnectResult(bool isSuccess) = 0;
```